`"header": true` on its own in `injection_location` restricts a Claude Managed Agents `environment_variable` vault credential, at creation, to substituting the secret into request headers. It suits most services, since most read an API key from a header. It is also the narrower of the options. The body is the broader exposure surface, because request bodies are often assembled from content the agent is working with.

```json
"injection_location": { "header": true }
```